**Q: I'm new to Claude Code. What sorts of jobs is Opus 4.7 a good match for?**

Anthropic said in its April 16, 2026 article on Claude Code best practices that Claude Opus 4.7 performs better on long-running tasks than prior models. For that reason, it called Opus 4.7 a good fit for tasks where supervision used to be the bottleneck. The examples it gave were complex multi-file changes, ambiguous debugging, code review across a service and multi-step agentic work. As a starting point, Anthropic recommended keeping the effort level at `xhigh`, the default for Opus 4.7 in Claude Code, and seeing how far your first turn takes you.